**Who is World Wide Technology, the company in Anthropic's Claude Code case study, and what does "customer zero" mean there?**

World Wide Technology (WWT) is a large, privately held global technology solutions provider based in North America, with more than 35 years of experience. It delivers AI and data, cloud, cybersecurity, networking, data center and automation solutions to enterprises, public sector organizations and service providers. Anthropic's customer case study lists WWT under the software industry, with Claude Code as the featured product. "Customer zero" describes how WWT uses Claude: it proves each use on its own business first and then brings that experience to the organizations it serves.